Strong applicants who are not the first choice still need an honest update, and what makes that update useful is a firm date for the answer. One sample line reads, "I'm talking to a couple of people this week and will know by Friday Aug 8." Anthropic's Small Business plugin calls this a hold message in its hiring-screener skill. The skill warns that breaking the promised date is worse than having sent nothing, so the follow-up goes on the calendar when the hold is sent and must be kept.